`organization_id` is a query parameter of List Plugin Installation Settings (`GET /v1/organizations/plugins/{plugin_id}/installation_settings`) in the Plugins API for Claude Enterprise organizations. It lets a `read:org_audit` or `read:compliance_org_data` key, created for all of a parent organization's linked organizations, read a child organization of that parent instead of the organization the key was created in. The value is the child's UUID or its `org_`-prefixed ID. Any other key may pass only its own organization's ID. A key with no organization of its own must always pass `organization_id`.